Three days at a conference left Amara, a marketing coordinator, behind on her campaign channel in Slack. It is now Thursday. She remembers everything up to the weekend and only cares about what was said after that, so a summary of the channel's entire history would be too much.

Claude Tag lets her set the time window in plain words. In the campaign channel, which Claude is in, she posts:

```text
@Claude catch me up on this channel since Monday.
```

The words "since Monday" bound the work to the days she missed. Claude reads the channel history, posts progress in the thread under her message, and delivers the recap there. A bounded window also gives her a summary in a shape she can check. No connections are required, because this kind of recap works on Slack history alone.